Halfway through porting a conference-scheduling backend from PHP to C#, a developer needs the matching client for its Claude calls. The backend uses Claude Models on Google Cloud (Anthropic managed), where Anthropic operates the Claude API, and the PHP code builds `Anthropic\GoogleCloud\Client`.

This offering is called through the Anthropic SDK for each language. The client is `AnthropicGoogleCloud`, with these language-specific names:

| Language | Client |
| --- | --- |
| C# | `AnthropicGoogleCloudClient` |
| Go | `googlecloud.NewClient()` |
| Java | `GoogleCloudBackend` |
| PHP | `Anthropic\GoogleCloud\Client` |
| Ruby | `Anthropic::GoogleCloudClient` |

The C# port therefore uses `AnthropicGoogleCloudClient`. In every SDK the client name contains `GoogleCloud`, written all lowercase in Go. A client with `Vertex` in its name is the wrong pick here, because it targets Claude Models on Google Cloud (Google managed).